Whether a Claude request that searches the web is eligible for zero data retention (ZDR) or HIPAA readiness comes down partly to the tool version. In general both are marked eligible, ZDR has restrictions for Covered Models, and the live results come back within the API response. Starting at `web_search_20260209`, dynamic filtering removes default eligibility for Legacy ZDR, EFS ZDR and HIPAA readiness, and `"allowed_callers": ["direct"]` on the tool turns that filtering off. These statements apply to the `web_search` tool on the Messages API endpoint `/v1/messages`.